A developer whose identity provider is already an OpenID Connect issuer can use its tokens to prove the back end's identity to `auth.claude.com`, the host that handles approval and code exchange for Claude Platform OAuth, currently a beta service. No particular vendor is required, because every OpenID Connect issuer works. The mechanism that accepts these tokens is Workload Identity Federation.